**Does someone have to ping Claude Tag every single time, or can it run on its own? If it can, does it get different permissions when nobody kicked it off?**

It doesn't need a fresh ping each time. A Claude Tag task in Slack can run on a schedule, which is called a routine. It can also follow a pull request and act when that pull request changes, or keep going across many turns in one thread.

Permissions stay the same either way. The channel's access, meaning the connections an admin set for that channel, applies whether a person or a schedule started the task. A scheduled run reaches the same systems through those connections as a request typed in that channel.